In a personal-finance chat app, a user asks about grocery spending, then five turns later asks about restaurants. Both questions need `get_transactions`, one of many functions that Claude loads only on demand. The developer is about to write code that tracks which functions were found earlier and pastes their definitions back into the prompt.

That code isn't needed with the Claude API's tool search tool. When a search discovers a tool marked `defer_loading: true`, the result contains a `tool_reference` block that names it. The API expands `tool_reference` blocks into full definitions throughout the conversation history, so Claude can call `get_transactions` in later turns without searching again.

The app's job is to pass earlier assistant content back unchanged, including the `server_tool_use` and `tool_search_tool_result` blocks, and to keep sending the same `tools` array with the search tool and every deferred definition.